A contractor writing automation for a retail chain already holds the admin key for the client's Claude organization. She wonders whether that key is enough to manage the accounts that the client's software runs under.

It is not. In the Claude API, every service account endpoint under `/v1/organizations/service_accounts` refuses Admin API keys. That applies to creating, listing, getting, updating and archiving service accounts, and to adding, listing and removing their workspaces. Each of these calls requires an OAuth access token with the `org:admin` scope.

There are two sources for such a token. One is a workload identity federation (WIF) rule. The other is this login command:

```
ant auth login --scope org:admin
```

The contractor therefore obtains the OAuth token first and uses it, rather than the Admin API key, for all service account calls.